Timing decides whether masking text costs a Claude conversation its earlier reasoning. Text masked before Claude ever receives it leaves nothing to change later. Text masked in a turn Claude has already seen changes the history that later `thinking` blocks are checked against on replay. Occasional after-the-fact removals made for safety or privacy are accepted and should not be reverted. Where the harness does this to sent turns routinely, though, the fix is to move the redaction step ahead of the first send.